# Side by side: one upload request, two outcomes for pinned and unpinned plugins

In the Plugins API, which only Claude Enterprise organizations have (not Claude Console organizations or those with HIPAA readiness enabled), a new build of an existing plugin is sent with one request:

```
POST /v1/organizations/plugins/{plugin_id}/versions
```

The Enterprise Admin API key needs the `write:plugins` scope, and the body takes the `files[]` and `release_notes` fields used when a plugin is first created. The target has to be an organization-owned plugin in a `manual` marketplace. A plugin owned by a member answers `403`.

What follows depends on the pin. The *served version* is the one members receive, and a *pinned* plugin is held at a chosen served version.

| Question | Unpinned plugin | Pinned plugin |
| --- | --- | --- |
| Is the upload stored? | Yes | Yes |
| Is it served? | Normally, as soon as it is stored | No |
| What serves it? | Normally the upload itself | Someone choosing it as the served version |
| What should you watch? | With content scanning on, members can lose the plugin | Members stay off the new build until that choice is made |

The scan may be unfinished when the upload returns. The response can read:

```json
"content_scan": { "status": "processing", "assessment": null, "reason": null }
```

A stored version belongs to the plugin's history in either column. `GET /v1/organizations/plugins/{plugin_id}/versions` reads that history with the `read:plugins` scope and a `limit` between 1 and 1,000. Results are sorted by `created_at` descending, so the top item is the one `latest_version_id` names. On a pinned plugin, that newest item can differ from what members are served. The Python SDK call `client.organization.plugins.versions.list(plugin_id, limit=50)` can be iterated directly and requests additional pages as the loop needs them.